**How to run a first-pass review with `/privilege-log-review`**

The `/privilege-log-review` skill in the litigation-legal plugin of Anthropic's claude-for-legal repository researches the forum's privilege-log rules first, then works through the log in three steps. A confirmation gate follows before anything is served.

1. **Check the format.** The log needs a date, an author, all recipients (TO, CC and BCC), the document type, the privilege claimed (attorney-client, work product or both), and a description that allows privilege to be assessed without revealing privileged content. Missing fields are flagged for completion before the substantive review starts.

2. **Review each entry.** Entries are identified by entry number and Bates number, the identifier assigned to a document's pages in discovery:

```
Entry [N] ([Bates]): [✅ Priv | ✅ Priv + ⚠️ Flag | ❌ Not priv (assessed)]
```

A ✅ carries a one-line reason. A ✅ + ⚠️ carries the question for the attorney and the evidence each way. A ❌ carries a one-line reason, and the designation remains on the log.

3. **Look for patterns.** A repeating issue, such as the same third party on 50 entries, can be resolved by one decision. Descriptions so vague that a court would order in camera review (inspection by the judge in private) are noted. Over-designation is surfaced, but only the attorney decides to narrow the log, since under-designation waives privilege and over-designation can be corrected.

4. **Stop before service.** Before the log is served on the opposing party, or documents are designated Confidential, Highly Confidential or AEO under a protective order, the skill has Claude read the user's role under `## Who's using this` in the plugin's CLAUDE.md. The log is not treated as service-ready without an explicit yes. Review, sorting and flagging need no such gate.